The log for a vineyard's irrigation-planning tool shows that a contractor opened the Claude Console at 9:14, and then the trail goes quiet. The developer wants to know what was edited afterward.

The tool uses Claude Models on Google Cloud (Anthropic managed), the Claude API run by Anthropic and reached through a Google Cloud project. There, a full trail has two parts. Cloud Audit Logs in the project records only requests that pass through `claude.googleapis.com`. Its Admin Activity logs capture the moment someone opens the Claude Console, but they can miss what that person does next.

Changes made inside the Claude Console are recorded elsewhere: turn on the Compliance API and read its Activity Feed. The developer keeps Cloud Audit Logs for API activity and adds the Activity Feed for Claude Console changes.